**Q: I submitted my plugin from a private repo and now its page says "Publishing needs a public repository." How do I get past that?**

It takes two steps, in order. First, make the repository public on GitHub. Then open the plugin's page in the developer portal for Anthropic's directory (claude.ai/directory/manage) and select **Check for new commits**. Until then, the page keeps showing **Publishing needs a public repository**. The message is expected for a plugin submitted privately: Anthropic's directory lets you validate and submit from a private repository and scans it while it's private, but a plugin can be published only from a public one.